A small game studio writes its engine in C++ and wants shopkeeper characters to improvise dialogue with Claude. The lead programmer, Oskar, asks Claude Code for client-library examples and wonders why none arrive in C++.

Claude Code bundles the `claude-api` skill, an open-source Agent Skill that gives Claude current reference material for building on the Claude API. Its supported languages are Python, TypeScript, C#, Go, Java, PHP, Ruby and cURL. C++ is not on that list, and neither are Rust and Swift. For those three languages the skill falls back to cURL/raw HTTP examples in place of SDK documentation.

Oskar can type `/claude-api` followed by his request. The examples he gets show the HTTP requests themselves, which he can reproduce with the networking code his engine already has.